The dcf-model skill in Anthropic's financial-services repository uses a three-color font convention for discounted cash flow (DCF) models built in Excel. Inputs are set in blue, formulas in black, and links between sheets in green. The convention is checked in the mandatory structure verification before delivery and appears again in the skill's final output checklist.